The bucket's status shouldn't serve as your alarm for a customer-owned bucket in Enterprise Frontier Safeguards (EFS, in beta), and neither should an email. To notice a failure, watch whether new objects keep appearing under `slab/`, where Sealed Safety Data arrives. Once you spot a problem, do two things as soon as you can: let your Anthropic account team know, and restore the bucket so that data isn't lost.